Session details such as a version string or account line tempt developers to rebuild the system prompt for each Claude API request, which invalidates earlier `thinking` blocks under the preserved-thinking prefix check. Put those details in the first turn and leave them there. When instructions must change later, add the new ones at the end of the history as a `role: "system"` message, on a model that accepts such messages mid-conversation (Claude Sonnet 5 does not). If the content is a file, use that placement only when nobody but you, the developer, controls the file.